When Anthropic refuses a request with a 400 approval error in a workspace that has Enterprise Frontier Safeguards (EFS) turned on, the field to read is `error.details.error_code`. Its value is `storage_not_approved`, `human_review_exemption_not_approved` or `access_transparency_not_approved`. A platform that offers EFS to customers may also see one of these from its workspace without EFS, and that one is `access_transparency_not_approved`.